**Q: Is Claude Cowork BAA-eligible or not? I've heard both answers.**

Both answers can be true, because it depends on where Cowork runs. Cowork in Claude Desktop is eligible under Anthropic's Business Associate Agreement (BAA) with the HIPAA configuration applied. Cowork in the cloud is not covered under the BAA. The HIPAA configuration is applied by the Claude Enterprise organization's Primary Owner to Claude Code (local mode) and Cowork (local mode), and it is a separate step from enabling HIPAA. In an organization that has enabled HIPAA but hasn't applied the configuration, members can still use Cowork where an Owner has it turned on, but it is not covered.